Founders using a product-naming tool on `claude-opus-5-6` click "branch" to explore playful names and serious names side by side. The developer wonders whether every click costs a request, and whether a branch can begin from the fourth reply instead of the latest.

The tool uses message threads, a beta feature (header `message-threads-2026-08-12`) that keeps conversations on the server. The SDK helper's `thread.fork()` makes the branch (C# and Go: `thread.Fork()`; PHP: `$thread->fork()`; Ruby: `thread.fork`). The call itself sends nothing. When the fork takes its first turn, it sends the full conversation in a new create request, and from then on the two threads are independent.

Branching from the fourth reply isn't something a fork does, since it always takes the whole conversation. For that, the developer starts a new thread from the helper's params with `messages` cut back.